**Keeping a copy to catch changed totals**

Store the report you billed from. If you charged `CC-4410` $1,164 for November, a later request for November may return a different figure, and only a saved copy shows which rows moved. Passing a sum check doesn't rule this out, and no calendar date closes the month. The behavior applies to past-month totals for a claude.ai project or project tag value in the Usage and Cost Analytics API, where grouping by project or tag is in beta for Claude Enterprise organizations with access to project tags.